Claude Cowork produces a better reconciliation draft with two additions. The first is last month's reconciliation workbook: with it in the working folder, Cowork matches its tab structure, column names and tie-out cells. The second is a rounding threshold in the prompt, such as "treat anything under $25 as rounding", which saves the user from clearing pennies by hand.